**Reference card: where untyped data lives in the Anthropic Go SDK**

Typed structs in the Anthropic Go SDK describe the documented Claude API. Parameters and properties outside those types still have a place, and this card sorts them by location.

| Location | Direction | Tool |
|---|---|---|
| Query string | Request | `option.WithQuery()` |
| JSON body | Request | `option.WithJSONSet()` |
| JSON body | Request | `SetExtraFields` on the params struct |
| Property missing from the response struct | Response | `JSON.ExtraFields` |

**Requests.** Start from where the parameter has to land. The query string is served by `option.WithQuery()`. The JSON body offers two routes: the `option.WithJSONSet()` request option, passed to the call, or `SetExtraFields`, called on the params struct itself.

**Responses.** `JSON.ExtraFields` is a map of type `map[string]respjson.Field`. Its entries are the properties that came back in the response but have no definition on the struct. Because it is a Go map, a loop lists them all. Here `message` is a response struct such as the one `client.Messages.New()` returns:

```go
for name, field := range message.JSON.ExtraFields {
	fmt.Println(name, field.Raw())
}
```

**Looking further.** Package documentation is published at `pkg.go.dev/github.com/anthropics/anthropic-sdk-go/v2`. The SDK's code is hosted on GitHub at `github.com/anthropics/anthropic-sdk-go`, and its issue tracker accepts suggestions and questions as well as bug reports.